**Can I bookmark the session viewer URL that `ant` prints and reuse it later?**

No, that link isn't built for reuse. `ant beta:sessions connect <session-id> --web` serves the Console's viewer for a Managed Agents session from a local server, and the URL it prints works a single time, within two minutes. A saved copy therefore won't get you a new viewer.

The tab you already opened is a different matter: reloading it is fine. To open the viewer anywhere else, run the command again and use the URL from that run:

```sh
ant beta:sessions connect sesn_011CZkZAtmR3yMPDzynEDxu7 --web
```

Keep the `ant` process alive while you use the page, because the local server runs until Ctrl+C and the page talks only to that process.